A film-festival submissions system defines its entry record as a Pydantic class. The maintainer wants to look at the JSON description derived from that class, and tweak it, before any request reaches Claude.

`transform_schema()` from the Python `anthropic` package suits this. It prepares a schema for Claude's structured outputs (responses that follow a JSON schema) by moving constraints the API doesn't support into field descriptions, and it accepts a Pydantic model as well as a raw JSON schema. It differs from `client.messages.parse()` in what happens next: `parse()` sends the schema, while `transform_schema()` returns the transformed schema and sends nothing.

```python
from anthropic import transform_schema
from pydantic import BaseModel

class Entry(BaseModel):
    title: str
    director: str

schema = transform_schema(Entry)
print(schema)
```

Once satisfied, the maintainer passes it to `client.messages.create()` as `output_config={"format": {"type": "json_schema", "schema": schema}}`, with a supported model such as `claude-opus-5-6`.